# Worked example: sorting an organization's Claude setups by BAA coverage

An organization has signed Anthropic's Business Associate Agreement (BAA) and activated HIPAA readiness on its Claude Enterprise plan. It has not applied the HIPAA configuration to Claude Code (local mode) and Cowork (local mode). Every setup below uses standard retention, so each can access Covered Models such as Claude Fable 5. The open question is which setups are Eligible Services, meaning covered by the BAA.

**Chat on the Enterprise plan: eligible.** With HIPAA readiness activated, Chat is covered, and its standard retention gives access to Covered Models without any configuration change.

**Cowork in Claude Desktop: not eligible yet.** Coverage requires the HIPAA configuration on both local-mode products, so protected health information (PHI) must stay out of Cowork for now. Cowork in the cloud is not covered by the BAA, and it becomes unavailable once the configuration is applied.

**Claude Code through Claude Enterprise: not eligible.** Standard retention without the HIPAA configuration is outside the BAA, and PHI must not be submitted.

**Claude Code through a separate first-party (1P) API organization: not eligible.** On standard retention this route is uncovered too, with the same ban on PHI.

**Claude Code through Google Vertex: not eligible.** Services purchased through a third-party cloud provider fall outside Anthropic's BAA. The organization takes coverage questions to its cloud provider and its Anthropic account team.

**Result.** Of five setups that reach Covered Models, Chat is the only Eligible Service. Because these teams span organizations with different coverage, the customer must ensure that PHI travels only through Eligible Services configured according to the Implementation Guide for HIPAA Entities.